**Getting a verdict that a program can read**

A scheduled review is meant to hand back a verdict and findings that code can act on, which calls for a reply validated against a JSON schema. The Claude Cookbook's scheduled repository reviewer defines such schemas, requiring fields like `review_id`, `verdict` and `findings`, and gives one to the Claude Agent SDK for Python on every run. The option that carries the request is `output_format`, set to the `json_schema` type:

```python
options = ClaudeAgentOptions(
    output_format={"type": "json_schema", "schema": schema},
)
```